A marketing analytics company spent a year accumulating step-by-step instructions for its report-writing agent. Each rule patched a weakness in an earlier model. After moving to Claude Fable 5 with those instructions unchanged, the team finds the reports worse than a quick test run with a bare prompt.

The old instructions are a likely cause. Skills (reusable sets of task instructions given to the model) that were developed for prior models are often too prescriptive for Claude Fable 5 and can degrade output quality.

The recommended change is to refactor existing prompts and skills as part of the migration. The team reviews the older instructions and considers removing them if Claude Fable 5's default performance is better. In practice, that can mean producing the same report with and without a rule, then dropping the rule if the default result wins.